A site reliability engineer at a travel startup watches a timestamp to see when her trace export was last modified. It moved after a colleague re-sent the same authentication header, and she wonders which changes count.

The timestamp is `updated_at`, a read-only attribute of `anthropic_beta_telemetry_destination`, the OpenTelemetry destination resource in the public beta Anthropic Terraform provider. It records the time of the last change to the destination's configuration or state. An update that sets a header value always changes it, even when the value matches the previous one, which explains what she saw. An update that changes the destination's workspace list also changes it.

Two things leave `updated_at` alone. Changes to `delivery_health`, the attribute holding recent delivery results, don't move it. Adding or removing a single workspace on the destination's list doesn't move it either.